**I've been handed our company's Claude Enterprise rollout. What do I need to decide, and is there training that walks me through it?**

Claude Academy has a course for this, titled "Deploying Claude Enterprise with confidence: The five decisions that shape your rollout". It has you make five decisions about how Claude works for your organization: Structure & Identity, Access, Governance, Spend and Visibility. You record those decisions in a rollout plan that you keep, so you finish with a document for your deployment. The course consists of 14 lessons and 1 quiz and takes 2.5 hours.